ChatAndBuild, a no-code AI app development platform, chose Claude after testing every major AI model, according to Anthropic's case study. Founder and CEO Christel Buchanan explained the outcome this way: "While other models struggled with multilingual consistency or generated brittle code, Claude delivered production-quality applications from natural language across 40+ languages." The comparison reflects ChatAndBuild's own evaluation.